Bash mode in Claude Code became reachable by pasting as well as typing on April 1, 2026. From version 2.1.89, a pasted `!command` switches to bash mode just like a typed `!`, provided the prompt is empty. Named subagents also became easier to find in that release, which added them to the suggestions of the `@` mention typeahead.